A green banner on a bike-sharing company's internal dashboard says "All events accounted for" after each clean nightly comparison. The developer wants to know if that wording is accurate.

It overstates things. The comparison is the daily Security posture check on the Claude Compliance API: attestation activities held in a security information and event management (SIEM) store are matched against the Security posture endpoint's response. One gap is invisible to it. When the response leaves out an attestation on an automatic control, the check cannot tell that the attestation's activity is missing from the store. The response either carries no sign of the attestation or shows only `status` `failed`, and that value looks like the status the automatic check gives. "No mismatches found" describes the run without claiming that the store is complete.